**Beta compaction and related additions for Java**

Java code that sets the beta `compaction` parameter works with a union type named `CompactionConfig`, and signed compaction blocks are in beta with it. Both date from 2026-09-15, as do the beta `thinking_mismatch_allowed` entries in `input_transformations`. Enum types for workspace data-residency geo fields, `workspace_id` on user profiles methods, `url_sources` for the web fetch tool and auto mode tool permissions for Managed Agents were in the same release, Anthropic Java SDK 2.63.0.